**Troubleshooting: Claude Code has gone down the wrong path**

*Symptom.* Partway through a long Claude Code session, Claude is editing files in a direction you didn't intend, and you are writing prompt after prompt to talk it back.

*Fix.* Use rewind instead of corrective prompts. Claude Code creates a checkpoint at every user prompt, and rewind returns the session to one. With the prompt empty, double-tap Escape to bring up the rewind menu. Then choose what to roll back:

- If both the edits and the discussion went wrong, choose **Restore code and conversation**, which reverts the two together.
- If the files are fine and only the chat went astray, choose **Restore conversation**.
- If the chat is worth keeping and only the files need reverting, choose **Restore code**.

*Possible cause: an undirected compaction.* The `/compact` command swaps the conversation for a summary, and an important detail may have been left out of it. Next time, add instructions after the command, as in `/compact Focus on the --version flag implementation`. Whatever follows the command steers what the summary retains, which makes this form better than `/compact` alone.

*Possible cause: a skimmed plan.* Plan mode has Claude research the code and propose a plan before it executes. If that plan got only a glance, a gap in it may have surfaced as a surprise later. Read the next plan closely and ask Claude to add whatever is off or missing. Iterating at that stage is much quicker than cleaning up after a run.